**Briefing: The Retirement of Claude Opus 4.1**

On Aug 5, 2026, Anthropic announced in the claude.com changelog that Claude Opus 4.1 was retired. The entry, titled "Claude Opus 4.1 is now retired," was marked Deprecated and filed under the Engineering department and the API account type.

*What changed.* A model ID is the string that an application uses to name the model it wants to call. For Claude Opus 4.1, that string is `claude-opus-4-1-20250805`. According to the announcement, requests to this ID on the Claude API now return an error.

*Who has to act.* The change affects any application that still calls `claude-opus-4-1-20250805`. Such an application needs a different model ID, since the old one now yields an error. In the same announcement, Anthropic named Claude Opus 5 as the model it recommended in place of Claude Opus 4.1.

*A route for researchers.* Anthropic also pointed to a way of continuing to work with the retired model. Researchers can ask for ongoing access to Claude Opus 4.1, and they make that request through Anthropic's External Researcher Access Program.

*Key details.*
- The retired model is Claude Opus 4.1, with the ID `claude-opus-4-1-20250805`.
- The announcement was dated Aug 5, 2026.
- Calls to that ID on the Claude API end in an error.
- Anthropic's recommended replacement was Claude Opus 5.
- The External Researcher Access Program is where researchers request continued access.